Mapping a codebase's dependencies from runtime traces, import analysis, or build and compile logs is one thing to finish before an agentic modernization. The `map` command in the code modernization plugin offers a good start, though a codebase's age and size may call for more work up front. Teams also need a plan for dependencies and packages, a CI/CD compatibility check where one is needed, a code-freeze policy when modernizing in place, and a plan for telling active developers about freezes and new compatibility requirements. Anthropic lists these in Step 4 of "How to prepare for AI-driven code modernization projects."